**Create Plugin Version can succeed with a scan warning**

Create Plugin Version, the Claude API endpoint `POST /v1/organizations/plugins/{plugin_id}/versions`, can return HTTP 200 while the version's content scan carries a warning. A sample successful response includes this result:

```json
"content_scan": {
  "assessment": "warn",
  "reason": "credential_exposure",
  "status": "completed"
}
```

The status code therefore shows that the upload succeeded, while `content_scan` reports the scan's finding separately, or null if the version has not been scanned. The Plugins API is available to Claude Enterprise organizations only, not to Claude Platform (Claude Console) organizations or organizations with HIPAA readiness enabled.